A crossword-construction tool verifies clues online, and its loop sends another request whenever work stops partway. The developer assumed each request brought five fresh lookups, yet the second request ran out after one.

On Claude's web search tool in the Messages API, `max_uses` applies to a turn, and a turn can span several requests. A request continues the turn if it resumes after `pause_turn` or if its last message holds only `tool_result` blocks. Searches from the turn's earlier requests still count, so four earlier ones leave one of five. The exception is searches Claude ran from code execution through dynamic filtering (result filtering by code, on `web_search_20260209` and later), which are not carried over.

Resumable Messages, in beta, behave differently. When a turn is resumed with a resumption token, `max_uses` applies to each request, and the turn's total can exceed it.